**Q: I've held off on `track_progress` in Claude Code Action v1.0 because it forces tag mode, and I figured my custom prompt would get dropped. Is that what happens?**

It isn't. `track_progress`, the v1.0 input that turns tracking comments back on for automation workflows, works with custom prompts. Your `prompt` is injected as custom instructions while the context is maintained. The input also preserves GitHub context by automatically including all PR or issue details, comments and attachments. With `track_progress: true` and a `prompt` set together on a supported event, Claude receives your instructions along with that GitHub context, and the action creates progress indicators like those of v0.x agent mode.